A developer for a catering company runs a Model Context Protocol (MCP) server that takes event orders. Customers type their menu choice as free text, and his homemade parser stumbles over replies like "the veggie one, I guess".

MCP elicitation, the client feature that lets a server request information from the user, supports two modes: form mode and URL mode. Form mode fits his problem. The server asks the client to collect structured data from the user and includes a schema in the request. The client uses that schema to build an input form and to validate the response. URL mode instead gives the user a URL to open.

In protocol version 2026-07-28, the `params` of his `elicitation/create` request could be:

```json
{
  "mode": "form",
  "message": "Choose a menu for the event.",
  "requestedSchema": {
    "type": "object",
    "properties": {
      "menu": {
        "type": "string",
        "enum": ["vegetarian", "fish", "meat"]
      }
    },
    "required": ["menu"]
  }
}
```

The client must have declared form mode for the server to use it.